# Decision guide: deleting a commercial Claude account

Anthropic's commercial products, such as Claude for Work (the Team and Enterprise plans) and the Anthropic API, route a deletion request according to what is being deleted. This guide does not cover consumer plans such as Claude Free, Pro and Max.

**You want your own user account deleted.** If you use Claude for Work, Claude for Enterprise or the Console as an individual inside an organization, contact your account's Primary Owner, Owner, or account manager and ask to have your account deleted.

**You want the organization's whole account deleted.** For a Claude for Work account on a Team or Enterprise plan, or for an API account, the request goes to Anthropic's Support team. It has to come from the account's Primary Owner, so anyone in another role needs to ask the Primary Owner to make it.

**You are deciding when to remove a colleague from a Team or Enterprise organization.** Consider two kinds of content first, because removal treats them differently:

| Content the member created | Access for remaining members after removal |
|---|---|
| Projects | Depends on the visibility settings of each project |
| Chats | Lost, and this includes chat snapshots shared with the organization |

The project row has no single answer, so each of the departing member's projects needs its own look. The chat row has no such condition: sharing a chat snapshot with the organization does not keep it reachable for colleagues once its creator has been removed.